A brewery's stock-planning tool runs a cron script that should hand a Claude Managed Agents session its morning task and log the replies. The developer's first draft called `ant beta:sessions connect`, the command she uses at her desk. Its terminal view needs an interactive terminal, which cron doesn't provide. Only the `--web` form works without one, and that form is a browser viewer.

Scripts use two other beta subcommands of Anthropic's `ant` CLI, `ant beta:sessions:events stream` and `send`. The stream delivers only events emitted after it opens, so it goes first (this pattern needs `ant` 2.14.1 or later):

```sh
exec {stream}< <(ant beta:sessions:events stream --session-id "$SID" --format jsonl)
sleep 1
ant beta:sessions:events send --session-id "$SID" \
  --event '{type: user.message, content: [{type: text, text: "Plan today'\''s restock"}]}'
```

The `sleep` is there because `ant` prints nothing when the stream connects. The script then reads events from `$stream`.